**Getting from a tool call to a final answer**

A Claude API response that ends in a tool call has no answer yet, so a Python agent keeps going. It saves the entire response as an assistant message, thinking included, and stops if no tool was requested. Otherwise it answers every `tool_use` block with a `tool_result` matched by ID, all in a single user message. With `RECORDS` as a lookup dictionary, the loop body after each request is:

```python
messages.append({"role": "assistant", "content": response.content})
if response.stop_reason != "tool_use":
    break
messages.append({"role": "user", "content": [
    {"type": "tool_result", "tool_use_id": b.id,
     "content": RECORDS.get(str(b.input["id"]), "Not found")}
    for b in response.content if b.type == "tool_use"
]})
```

The repeated request is `client.messages.create`, with `tools`, `messages=messages` and `thinking={"type": "adaptive", "display": "summarized"}`.